Priced design options shown on real products are what a user gets back after describing the merch they need, whether that is a gift with their logo, event hoodies or team shirts. The brand for those designs is read either from the user's website or from an uploaded logo, and suitable products are suggested along the way. This is how the Claude marketplace listing for the Merch Maker plugin describes its handling of a request.